`otlpAttrMaxChars`, the Claude Desktop on 3P (third-party deployments) key that limits the character length of captured telemetry content, has different bounds in the Claude add-in for Microsoft 365. With the key unset, the add-in uses 4,000 characters, whereas tasks and Code sessions use 61,440. The key accepts values up to 15,000,000, but the add-in counts anything above 32,000 as 32,000.